CoinMarketCap MCP, the cryptocurrency analysis toolset offered as a plugin in the Claude marketplace, is powered by CoinMarketCap. The marketplace listing ends its description with that attribution and calls CoinMarketCap "the world's most-referenced cryptocurrency data platform." That phrase is the listing's own characterization of the platform behind the plugin's price quotes, market metrics, news, on-chain metrics and derivatives data.